Moving a tool-calling application from the Claude API to a cloud provider raises the question of whether schema-validated inputs remain available. On AWS, the status is stable for Amazon Bedrock, Amazon Bedrock (bedrock-runtime) and Claude Platform on AWS. It is also stable on Microsoft Foundry, on both the Google managed and Anthropic managed forms of Claude Models on Google Cloud, and on the Claude API itself. The feature in question is strict tool use, set with `strict: true`.